Late in the week, a core facility bioinformatician is still waiting for a model to finish fitting on a tissue dataset with a very large number of spots. He is running DestVI, the scvi-tools method that estimates cell type proportions per spot. For slow training, the spatial deconvolution guide in the scvi-tools skill of Anthropic's bio-research plugin gives a large spatial dataset as the cause and recommends two changes: reduce `max_epochs` and increase `batch_size`.

The `max_epochs` setting controls training epochs. In the guide's complete DestVI pipeline, the function `deconvolve_spatial` defaults to `max_epochs_ref=200` for the reference model and `max_epochs_spatial=500` for the spatial model, and passes the latter along like this:

```python
spatial_model.train(max_epochs=max_epochs_spatial)
```

He can lower `max_epochs_spatial` below 500 and raise `batch_size`. The guide's troubleshooting entry gives the direction of each change but no specific values, so the numbers are his to choose.